# Code review: npm entries in a Claude Code marketplace

A pull request adds two plugin entries to a Claude Code marketplace's `marketplace.json`, both with an `npm` plugin source.

```json
{ "name": "formatter", "source": { "source": "npm",
  "package": "https://github.com/your-org/formatter/releases/download/v2.0.0/formatter.tgz" } }
```

```json
{ "name": "linter", "source": { "source": "npm",
  "package": "@<SCOPE>/<NAME>@2.0.0",
  "version": "^2.0.0",
  "registry": "http://npm.example.com" } }
```

**On `formatter`:** This install will fail. Claude Code refuses tarball links hosted on github.com, and a GitHub release download is no exception. The same refusal covers gist.github.com, gitlab.com, bitbucket.org, and git.sr.ht. The single exemption is a GitLab npm registry link under `gitlab.com/api/v4/`.

Replacing the link with the repository's git address won't help. Claude Code inspects `package` before it fetches anything and rejects git addresses, folder or `file:` paths, and `npm:` aliases, with an error naming the value and the reason. A git repository belongs in a `github`, `url`, or `git-subdir` source, a folder inside the marketplace takes a relative path, and an alias should be replaced by the package's own name.

**On the `linter` version:** The `^2.0.0` range goes unused here, because `version` is used only when `package` has no version appended. Keep either `@2.0.0` on the name or the `version` field, which accepts a version, a semver range, or a dist-tag. Dropping both would fetch `latest`.

**On the `linter` registry:** Change the URL to `https`. Plain `http` is accepted only when that registry is the installing user's own default npm registry; for everyone else the install stops before npm contacts it. A tarball link over `http` faces the same rule and the same exception.